**We ran a test attestation five minutes ago and the allowlist alert is quiet. Did we do it wrong?**

*Refreshing the SIEM and seeing nothing yet.*

Possibly not. Both test activities, the attestation and the clearing, can take a while to reach the Compliance API Activity Feed, so your security information and event management (SIEM) system may not have them yet.

While you wait, check the setup. The Security posture allowlist rule alerts on attestation changes by people outside your list, so the tester must be able to attest and must not be on that list. The control should have had no attestation, and its result should be one that no one relies on. Make sure the tester clears the attestation, because it can change that control's result until it is cleared.